**Preflight checklist for demoing a live Managed Agents session**

You plan to show teammates a Claude Managed Agents session at work, using `ant beta:sessions connect` to load its transcript, follow it live and step in by hand. Go through these checks beforehand.

- [ ] **The CLI is recent enough.** `ant beta:sessions connect` needs version 1.32.0 or later of the `ant` CLI.
- [ ] **The session already exists.** The command attaches to an existing session, identified by its ID.
- [ ] **The session can still take input.** The terminal view is read-only for a session that is `terminated` or deleted, so you couldn't demonstrate sending a message from it.
- [ ] **Any scripted part uses the event commands.** If a helper script feeds the agent a prepared message or logs its activity, build it on `ant beta:sessions:events send` and `ant beta:sessions:events stream`. Without `--web`, `ant beta:sessions connect` works only in an interactive terminal.
- [ ] **You know which browser window will show the viewer.** With `--web`, the CLI prints a URL for the Claude Console's session viewer and opens it in your browser. That URL can be opened just once. To choose the window yourself, skip the automatic opening and paste the URL:

```bash
ant beta:sessions connect sesn_011CZkZAtmR3yMPDzynEDxu7 --web --no-browser
```

- [ ] **You will paste it promptly.** The URL must be opened within 2 minutes of being printed, so don't run the command at the start of a long introduction and open the link afterward.
- [ ] **You have a plan for moving the viewer.** Reloading the tab you opened works. Showing the viewer anywhere else, such as a different browser, means running the command again for a new URL.